`anthropic.BetaManagedAgentsAutoPolicyParam` is the Go SDK's beta struct for the auto permission policy of the Claude Managed Agents agent toolset. It is passed empty, as a pointer, in the `OfAuto` variant. To make it the toolset's default, that variant is set on `PermissionPolicy`, of type `anthropic.BetaManagedAgentsAgentToolsetDefaultConfigParamsPermissionPolicyUnion`, which in turn sits inside `DefaultConfig`, of type `anthropic.BetaManagedAgentsAgentToolsetDefaultConfigParams`.

```go
toolset := &anthropic.BetaManagedAgentsAgentToolset20260401Params{
    DefaultConfig: anthropic.BetaManagedAgentsAgentToolsetDefaultConfigParams{
        PermissionPolicy: anthropic.BetaManagedAgentsAgentToolsetDefaultConfigParamsPermissionPolicyUnion{
            OfAuto: &anthropic.BetaManagedAgentsAutoPolicyParam{},
        },
    },
}
```